**Where do I switch on the 30-day retention that Claude Opus 5.6 wants on Amazon Bedrock, and what happens if I skip it?**

Start from AWS's Anthropic model cards in the Bedrock user guide. Open the card for Claude Opus 5.6 and follow its instructions for turning on 30-day retention.

Skipping it blocks the model. When data retention is off and your account hasn't been confirmed for zero data retention, Amazon Bedrock rejects requests to Claude Opus 5.6. That leaves two ways to get requests accepted: turn retention on, which means prompts and responses are retained, or have Anthropic or AWS confirm that your account can use this model with zero data retention. Your account team can tell you whether you qualify for the second.